**Reference Sheet: Delivery Hero's Reported Figures**

The Claude customer case study on Delivery Hero gives the numbers below. It classifies the company as a large software-industry customer in EMEA on the Claude Platform, with Google as partner. Herogen is Delivery Hero's autonomous software delivery agent, built on Claude Opus 4.5 as its primary coding model, and a pull request (PR) is a proposed code change for review.

**Company scale**
- Delivery Hero was founded in 2011.
- It operates in about 65 countries, linking customers to restaurants, grocery stores and shops through local brands.
- The group processes over 11 million orders daily.

**Model preference**
- The company's CTO group voted nine to two for the Claude setup over the next closest alternative in a survey.
- Claude models made up roughly 95% of all requests that central engineering teams sent through LiteLLM, the proxy in front of Google Cloud.

**Herogen's growth**
- The MVP shipped in Q4 2025 with one merged pull request.
- The Q1 2026 goal was 100 merged pull requests. Rodrigue Schäfer, Vice President of Platform, said it was met before Herogen went GA in February.
- Schäfer said that raised goals of 500 and then 1,000 were also met, and that the quarter closed at 18 times the original goal.

**Herogen's output**
- The agent produced more than 100 merged pull requests per day, about 9% of all PRs. Schäfer noted that a typical engineer produces that volume in an entire year.
- Only about 15% of the company's engineers were using it.
- Its success rate on assigned tickets was 85%, with most needing zero to one developer interactions.